Working on an internal admin tool, Sofia is adding a screen that shows the files from a Zoom data export and then fetches a link to download a requested file. That takes two API calls, and she wants to know if she must request two permissions.

One permission serves both. The partner-built Zoom plugin in Anthropic's knowledge-work-plugins repository has a granular scopes reference that maps Zoom endpoints to OAuth permission strings, and its Data Requests table gives the same scope for Get download link for data access request file and for List downloadable files for export data request:

```
data_request:read:download:admin
```

Sofia adds that single string for both calls. It is listed only with the `:admin` suffix. If her screen also showed earlier requests, List data request history would need a different scope, `data_request:read:history:admin`.